**tau2-bench retail: data split and scoring in Anthropic's `hillclimb` searches**

tau2-bench retail is a 114-task conversational agent benchmark domain on which Anthropic ran two searches with the Claude API skill's `hillclimb` command. The tasks were divided evenly: 57 for the search and 57 held out, which the search never read. Each starting point and the confirmed configuration were scored as the mean of three held-out runs. Steps that were kept were judged on two runs, and other candidates received one or two.